**Variety of message types in prompt examples**

The examples in a Claude prompt should cover different kinds of messages, chosen to resemble the ones Claude will actually answer. For an app on Claude Platform that replies to customer reviews, a good set might include a complaint, a compliment and a question, each paired with the reply you want. A narrow set causes trouble: if every example answers a complaint, Claude might apologize to a happy customer.